Someone who leaves a long build running in the background may wonder whether Claude has to be told that the build is over. No such message is required while a goal is active in Claude Code. The finished result of a background shell command or a subagent arrives as a fresh turn that Claude Code starts for Claude, and work toward the condition continues from there. The command that sets that goal and its completion condition is `/goal`.